An engineer on a customer support team, Daniel, has three things he wants to share with Claude through the server he is building: an action that issues refunds, the team's policy handbook, and a reusable set of instructions for drafting replies. So far he has packaged all three the same way and wonders whether that is right.

A server built on the open standard MCP can expose tools, resources and prompts, and Claude Academy teaches the choice among them. In the course "Build an MCP server", the part called "Choose what to expose" has three lessons:

- Choose between MCP tools, resources, and prompts
- Add a resource to your MCP server
- Add a prompt to your MCP server

Daniel can start with the first lesson to sort his three items, then use the other two for adding a resource or a prompt.